Before trimming a helper agent's instructions, a developer at an accounting-software startup wants to know what the helper already has when it starts, so that he doesn't repeat things it gets anyway.

In the Claude Agent SDK, a subagent that is not a fork (a fork copies the parent conversation) starts with a known set of inputs. It has its own system prompt from `AgentDefinition.prompt` and the prompt that Claude passes through the Agent tool. It has the project CLAUDE.md, loaded via `settingSources`, unless the agent sets `omitClaudeMd`. It has tool definitions, either inherited from the parent or limited to the subset named in `tools`, and filtered for background runs. It also receives the main session's extended thinking configuration. If his project conventions are in a CLAUDE.md that loads this way, he needn't copy them into `prompt`.